The fictional INC-2009 thread, a test fixture in Anthropic's oncall-kit, models an ordered CI triage. Dan Kovac first suspects runner capacity and drops the idea because `runner.available` is flat. He then scopes the failure rate by pipeline over 6 hours against the previous day:

```
sum(ci.test.failures) by (pipeline)
```

Next come a timeline check of the releases feed and of merges to ci/ paths in the last 2 hours, and a reading of one full failure log instead of only its summary. He names the root cause, a skip-filter over-match, calls for a revert, and resolves at the +18m mark with metrics back to baseline.